# Decision guide: Claude Tag isn't doing what Slack users ask

When `@Claude` fails to help in Slack, two questions narrow the cause: does Claude say anything at all, and how far does the problem reach?

**No reaction or reply anywhere in one workspace.** If channels and DMs are all silent and nothing changed on the Claude side, suspect lost authorization. Slack is able to revoke the Claude app's authorization for a workspace with no admin involved. Reinstall the app over the existing install, without uninstalling.

**No reaction or reply in any workspace of an Enterprise Grid.** The organization-level authorization can be revoked on Slack's side in the same manner, with no change in Claude. Mentions then never reach Claude, in channels or in DMs. The reinstall has to be done for the entire organization, again over the existing app.

**Channels work, but some people's DMs redirect to setup instructions.** On Enterprise Grid, a one-to-one DM follows the user's home workspace. Someone whose home workspace lies outside the pairing (the link between Slack and your Claude organization) keeps getting the redirect even once their account connects. Pair the whole Grid.

**A channel mention returns a retirement notice.** The notice says "The legacy Claude in Slack bot is retired effective October 5, 2026 and no longer responds in channels," and Claude doesn't do the task. Here the workspace is paired. The cause is the **Claude Tag version** setting of the channel or workspace, which is on **Legacy (disabled)** and needs to be **New**.